Direct API calls are the way Claude reaches a system from inside an app built with the Claude API. The app offers Claude a tool, and the app itself calls the underlying API. A help page on a company intranet, for example, could offer a `book_room` tool and make the booking through the company's room booking API. This approach fits when only one app that you build with the Claude API needs the system.